**When a change to `otlpContentCapture` applies**

The `otlpContentCapture` key is a managed configuration setting, deployed to each device with a device management tool, that lists the content categories Cowork's OpenTelemetry events can carry. A change to the key takes effect when Claude Desktop restarts. The change doesn't reach a Cowork session that already runs in the cloud. Claude Desktop follows the key from version 1.15962.0 for sessions on the user's computer and from 1.22209.3 for sessions that run in the cloud.